**Annotated listing: six arguments that tag an API buyer's traffic in Python**

On the Claude API, a user profile is the record of one end customer. Attributing requests to a profile lets a safety enforcement action apply to that customer instead of the whole organization. This Python SDK listing registers a customer that buys API access from you and sends one tagged request:

```python
profile = client.user_profiles.create(
    name="Example Corp",
    access_type="passthrough",
    external_user_details={"reference_id": "cust-123"},
)
message = client.messages.create(
    model="claude-opus-5-6",
    max_tokens=16000,
    messages=[{"role": "user", "content": "Hello"}],
    user_profile_id=profile.id,
)
```

**`client.user_profiles.create`.** This is the registration method. The TypeScript SDK spells it `client.userProfiles.create`. It returns a profile object, and the `id` on that object is what you attach to the customer's requests. On the Claude API, the call needs a Developer API key or a token with the `workspace:developer` scope, from a person or service account with the developer role or higher. An Admin API key is the wrong credential.

**`name` and `access_type`.** Both sit at the top level of the call. The value `"passthrough"` marks a customer that buys API access. For a customer that uses your product, omit the argument and the default, `application`, applies.

**`external_user_details`.** This object holds `reference_id`, here `"cust-123"`. The `reference_id` is nested and is not a sibling of `name`.

**`model`, `max_tokens` and `messages`.** These describe the Messages request itself, which goes to `claude-opus-5-6`.

**`user_profile_id`.** Added next to the three ordinary arguments of `client.messages.create`, it attributes the request to the customer. A request sent with no profile is attributed to no customer.

Creation isn't idempotent, so run the first call once per customer, store the `uprof_` ID on your customer record, and reuse it for every later message.